The `-refresh-only` flag on `terraform plan` has a specific use with the Anthropic Terraform provider: it shows when someone has enabled a federation rule in another workspace.

```bash
terraform plan -refresh-only
```

One condition limits it. The change appears only while no `terraform apply` has run since it was made, and after an apply this command no longer shows it.